**Decision guide: scheduled task or overnight routine in Claude Cowork?**

Travis Bryant, who runs US mid-market go-to-market at Anthropic, recommends two patterns to sales teams starting with Claude Cowork. The kind of work decides which one applies.

**If the work is small, recurring prep, put it on a schedule.** This is Bryant's first recommendation. Scheduled tasks run themselves, and he found the scheduler a bigger unlock than his call-prep skill. While prep was a slash command, he had to remember it; once it ran on its own, he stopped forgetting it.

**If the output must follow a fixed layout, encode that format into the skill.** Bryant's forecast arrives in the exact layout his leadership reads, so his Monday time goes to commentary instead of formatting.

**If the team needs a starting point, look at Anthropic's Sales plugin.** It ships with baseline skills, call prep among them. Bryant notes that these are meant to be customized to match how a team actually works.

**If the work is a big strategic project, run it as an overnight routine.** This is his second recommendation. His showcase example is account propensity scoring across 4,000 accounts, the biggest project he has run through Claude Cowork. Each account needs such a score every fiscal year so that its account executive can prioritize the territory. Bryant says he did it in one night, where similar work in his earlier companies and roles consumed hundreds of hours across RevOps, FP&A and marketing.

**If a project keeps being deferred for lack of hours, consider the same shape.** He lists TAM (total addressable market) sizing, account research and comp benchmarking as candidates, and says the prompt can be refined the next morning if needed.